Priya maintains the intranet for a university library, including a staff rota and several internal web pages. She would like help updating them, but she worries that an edit could go live before she has agreed to it.

Her library uses Claude Desktop on third-party (3P), the version of Claude Desktop that sends model inference through a provider the organization configures. On Dec 10, 2026, the Claude changelog announced that its built-in Microsoft 365 connector works with SharePoint lists and HTML pages, if the admin allows them through the connector's scope setting.

By default, users of the connector are asked to confirm before a SharePoint list or page is changed or published. Under that default, Priya gets a confirmation request ahead of a change to the rota list, and likewise before a page is published. The confirmation is the default behavior, so her expectation holds while that default is in place.